**Host key refusal messages in Claude Desktop SSH sessions**

`Host key changed or not trusted` is one of six messages with a shared meaning in Claude Desktop SSH sessions: Desktop refused the host key, the key that a machine presents to identify itself. The other five are `Host key changed`, `<host>’s host key is not trusted`, `<host>’s host key has changed`, `SSH host key verification failed` and `Host denied (verification failed)`. In these strings, `<host>` stands for the machine's name. Whichever one appears, check the key before making another connection attempt. Some causes and steps differ when Desktop runs on a third-party provider such as Amazon Bedrock.